**How skills differ from conversation-level instructions**

Skills and prompts both guide an agent in Claude Managed Agents (beta), but they suit different situations. A prompt is a conversation-level instruction meant for a one-off task. A skill is a reusable, filesystem-based resource of domain expertise, and it loads on demand. Because of that, a skill eliminates the need to supply the same guidance again across multiple conversations.